**Decision guide: does the Code w/ Claude 2026 session on running two businesses match your interest?**

Code w/ Claude 2026 includes a session titled "Running every layer of two businesses with Claude Code." The questions below compare common interests with what its description on claude.com promises.

*Are you looking for detailed treatment of a single Claude Code feature?* The description rules this out directly, calling the session "Not a deep dive on one feature." Its stated scope is breadth: Claude Code applied to every function of two businesses.

*Do you want to see Claude Code used for work other than writing software?* Several of the functions named for this session are business tasks. Scoping, proposals, newsletters and market research are all on its list.

*Is your interest mainly technical?* The session also covers agentic products, security scans and pushing code to production. Those three, added to the four business tasks, make seven named functions in total.

*Do you prefer practical material?* The session is billed as a "practical look at Claude as operating system." In this framing, Claude Code is used throughout both businesses, from scoping and proposals to shipping code, rather than being examined through one capability.